An IT lead at a public health lab hears that Claude Desktop ran a shell command in a chat without stopping for a yes. She wants staff to be asked first, both for commands and for web pages.

Two settings on the Claude for Government Config page cover this: **Require approval for each command** and **Require approval for each fetch**. Release 2026.09.22.1 updated their help text to say that, with the settings off, Chat and Cowork fetch pages and run shell commands without asking. For Chat's shell commands, that behavior was new since Claude Desktop 2.110.0. To require approval, she turns both settings on.

Release 2026.12.16.1 later made Chat and Cowork run a safety check on shell commands even when Auto mode is off, on Claude Desktop 19.28495.0 or later, skipping any command that the check flags.